"Building effective human-agent teams," an Anthropic article from June 24, 2026, reports a finding about long-running AI agents: the best ones have many different ways to verify their work before a human looks at it. Code has tests, the article notes, but most other work can be verified as well. Its example is technical documentation, which can have rubrics and style guides applied to it.